Four checks catch known rejections before a client submits a Claude Managed Agents session create request that carries seed events. Confirm that the body is no larger than 32 MB, since a bigger one draws a 413. Count the `user.define_outcome` events, because a second one draws a 400, and so does one that lacks its `rubric`. Finally, add up the file-sourced `document` content blocks over every event; the 101st also draws a 400. The last three checks look at the contents of the `initial_events` array.